Open Targets is a plugin listed in the Claude marketplace, at claude.com/marketplace/plugins/open-targets. The listing describes it in a short phrase as a "drug target discovery and prioritisation platform." That description names two activities: discovering drug targets, and prioritising among them. The listing also refers to the underlying tool as the Open Targets Platform.